The MCP Inspector saves time during MCP (Model Context Protocol) server development by letting developers catch issues early. With this browser-based testing environment from the Python MCP SDK, a server's functionality can be verified on its own, before the server is integrated with Claude or with any other application that will use it.